**Does the prebuilt self-hosted worker get its own HIPAA status, or does it inherit one from somewhere?**

It inherits the status of Claude Managed Agents, which is "Not eligible" for HIPAA. That status applies to all Managed Agents sub-features. The prebuilt self-hosted workers, meaning the `ant` CLI worker and the Python, TypeScript and Go SDK workers that claim sessions and run their tool calls, are one of those sub-features, so they are not HIPAA eligible either.

Deployment choices leave this unchanged. An always-on poller and a webhook-triggered handler carry the same status, as do in-process sessions and one sandbox per session. The workers are in beta on the Claude API and on Claude Platform on AWS, and the HIPAA status covers `/v1/agents`, `/v1/sessions` and `/v1/environments`.